Ceviche MCP, the plugin that gives Claude read-only access to books kept in the Ceviche finance operations platform, has each user sign in with their Ceviche account. Its Claude marketplace listing states the resulting scope this way: "Claude sees exactly what you can see in Ceviche, and nothing more." Claude's view therefore matches that of the signed-in user.